As a repository's main branch moves ahead, open pull requests need to be kept current, and comments arrive from human reviewers, from Claude Ship's Code Review agent and from other review tools. In Anthropic's Claude Ship for GitHub, one agent acts on all of that feedback and keeps the pull requests up to date: PR Steward, which is in beta. It can start by itself or wait for a developer's request.